# Installation settings for organization-owned Plugins in the Claude Plugins API

An organization-owned Plugin in Claude Enterprise can hold installation settings, and each setting belongs to one target. A target is either the whole organization or a single RBAC Group. Administrators write these settings through the Set Plugin Installation Setting endpoint of the Claude API:

```
POST /v1/organizations/plugins/{plugin_id}/installation_settings/{target}
```

The same call creates a setting where the target has none and changes one that already exists.

Two path parameters identify what is written. The first, `plugin_id`, is the ID of the Plugin and begins with `plugin_`. The second, `target`, takes one of two forms: the literal word `organization`, which selects the Plugin's organization-wide setting, or the ID of an RBAC Group, which begins with `rbac_group_` and selects that group's own setting.

The request body carries the value in a parameter named `installation_preference`. It states the installation setting that the target is to hold for this Plugin, and it accepts four values:

- `required`
- `auto_install`
- `available`
- `not_available`

A successful call returns a `PluginInstallationSetting` object, whose `type` field reads `plugin_installation_setting`. This object has no ID of its own. The pair of Plugin ID and target is its address, and these are the same two values that appear in the request path.

Access depends on the kind of organization. The Plugins API, this endpoint included, serves Claude Enterprise organizations only. Claude Platform (Claude Console) organizations cannot use it, and neither can organizations that have HIPAA readiness enabled.